**Pull request: stop editing the `tools` array in the finance assistant**

*Problem.* Our assistant runs on Claude Fable 5.1 over the Claude API with preserved thinking, so a replayed `thinking` block verifies only if the prefix before it, tool definitions included, is unchanged. The request-diff script `prefix_diff.py` found two breaks, both of kind `tools_changed`.

1. `tools: X added` and `removed` lines, pattern `tool_set_changed`. An MCP server connected after the first request, and a permission change deleted `issue_refund` from the array. A provider that disconnects would trigger the same break.
2. `tools: X description changed at char N`, pattern `tool_schema_changed`. The description of `lookup_ledger` embedded a refreshed token, so the name held steady while the text moved. Dates, versions and live listings in a description or schema do the same.

*Changes.*

- Every known tool is declared at the start, and its definition is stored and replayed as sent for the whole conversation.
- A tool that shows up late is appended with `defer_loading: true`, which is safe while nothing references it, and a `tool_addition` in an appended system message announces it. We never append a regular tool.
- Revoking a permission emits a `tool_removal` block. The definition remains in `tools`, and a later call to that tool gets an ordinary "not available" error.
- Changing a definition under the same name takes the `inline-tools-2026-09-15` beta, where an appended `tool_addition` carries the new definition. Without the beta there is no append-only way to do it, so changed text ships under a new name such as `lookup_ledger_v2`.

*Limits.* `tool_addition` and `tool_removal` depend on mid-conversation `role: "system"` messages, which Claude Sonnet 5, for example, does not accept.